**Where to read per-user activity across Claude products**

An administrator who wants one member's claude.ai chat, Claude Code and Cowork activity side by side can read all three from one kind of object, `AnalyticsUserActivity`. Its fields include `chat_metrics`, `claude_code_metrics` and `cowork_metrics`, plus `claude_apps_tagged_request_count` for tagged requests and `connector_file_download_count` and `connector_file_upload_count` for connector file transfers. These objects arrive in the `data` array of `GET /v1/organizations/analytics/users`, the List User Activity endpoint. Sending the `anthropic-version` header is optional. Access needs a Claude Enterprise plan and a key scoped to `read:analytics`.